Logs at a translation agency showed something puzzling. A long contract translation came back, its output was the very first block of its message, and the request still failed with a complaint about ordering.

The translation is an async tool call on the Claude Messages API. Its first answer was a `tool_result` with `status: "running"`, and the finished text is a late result. The end of `messages` looked like this:

```json
[
  {"role": "user", "content": [{"type": "text", "text": "Use British spelling."}]},
  {"role": "user", "content": [{"type": "tool_result", "tool_use_id": "TRANSLATE_CALL_ID", "status": "completed", "content": "Translation ready."}]}
]
```

Being first in its own message doesn't protect the result. The API merges the two `user` messages, so the spelling note precedes the result, and the request returns `` `tool_result` blocks must come before other content ``. An image in the earlier message has the same effect. Moving the note after the result, or dropping it, clears the error.